**`AI_FLOW_*` variables in Claude Code GitLab jobs**

The `AI_FLOW_*` variables supply context to a Claude Code job in GitLab CI/CD (beta). `AI_FLOW_INPUT` is one of them, and a job can place it in the prompt with a fallback text:

```bash
claude -p "Task: ${AI_FLOW_INPUT:-'Review and update code as requested'}"
```

If a job can't write comments or open merge requests, confirm one of two things: that it runs in the context of the merge request, or that these variables give it enough context.